**Before I ask our infra team for resources: does self-hosting Claude Managed Agents mean a cluster from day one, or is there a smaller way to see it work?**

One machine is enough for a first run. Self-hosted Claude Managed Agents starts there with Docker Compose, and the Compose stack has three parts: the server, the PostgreSQL database that belongs to it, and a set of workers. The workers run each session in its own sandbox container, and that is where the agent's tool calls execute. Once the stack is up, you can chat with an agent from your terminal and confirm that its tools ran in a sandbox container.

This single-machine stack is meant for development. For production, Anthropic recommends the release's two Helm charts on Kubernetes.